Called away to see a patient, a physician-investigator has to stop working on a drug study design after only a few stages are done. He wonders whether closing the session will cost him that work.

Anthropic's clinical-trial-protocol-skill, from the anthropics/life-sciences repository, is designed for this kind of interruption. It saves all progress in waypoint files, which are JSON and markdown files kept in a `waypoints/` directory. The user can resume at any time by restarting the skill. On restart, the workflow automatically detects which steps are already complete and continues from the next one, and the skill states that an interruption causes no data loss. The physician does not redo the finished steps; he starts the skill again and the workflow picks up where it stopped.